**The "Enable Arbitrum" workflow in tres-settings-management**

"Enable Arbitrum" is one of the common workflows in the tres-settings-management skill, part of the TRES Finance plugin for Claude Code. The skill tells Claude to begin with a read, checking that ARBITRUM appears in the organization's list of disabled platforms:

```graphql
query { admin { disabledPlatforms } }
```

Claude is then to show the user "ARBITRUM: Disabled → Enabled" and ask for approval. The mutation comes last, only after the user has approved:

```graphql
setPlatformCollectionStatus(platformCollectionStatuses: [{platform: ARBITRUM, enabled: true}])
```